**Top-level `cache_control` on `client.messages.create`**

`cache_control={"type": "ephemeral"}`, passed as a top-level argument in the Claude API Python SDK, switches on automatic caching. It sits beside `model`, `max_tokens`, `system` and `messages`, and it causes the last cacheable block in the request to be cached. Individual content blocks need no annotation. This is the recommended form of prompt caching, the feature that caches large context to reduce costs.

```python
import anthropic

client = anthropic.Anthropic()

response = client.messages.create(
    model="claude-opus-5-6",
    max_tokens=16000,
    cache_control={"type": "ephemeral"},  # auto-caches the last cacheable block
    system="You are an expert on this large document...",
    messages=[{"role": "user", "content": "Summarize the key points"}]
)
```